`allowedWorkspaceFolders` is the setting an administrator uses in Claude Desktop on third-party (3P) to limit which files Claude can upload from a local Code session to a page in the built-in browser. Once it is set, Claude Desktop refuses any file that lies outside both the listed folders and the session's own folder. The refusal applies in every permission mode, including Auto mode and bypass permissions mode. Uploads themselves require version 19.39161.0 or later.